The final joint confirm is Step 5 of an eval-driven Claude cost-reduction search: a run of the full (model, prompt, effort) configuration. It reports against the same three adoption gates used in the rounds, namely quality band, cost margin and mechanism. Its number is the headline result, and the per-round selection scores are not. Three sequential selections, each made on the data that chose it, overstate the combined win.